A connect token is the credential that a tunnel stack needs when an MCP tunnel in Claude Enterprise runs on your own certificates. In that arrangement you create the certificate authority (CA), and an Owner or Primary Owner adds it in claude.ai. Because a person adds the CA, the stack goes without a setup token, and it needs no access to `api.anthropic.com`.